# `ElicitationHookInput` in the TypeScript Agent SDK

`ElicitationHookInput` types the data given to an `Elicitation` hook in the TypeScript Agent SDK. Its required strings are `mcp_server_name`, which names an MCP (Model Context Protocol) server, and `message`. Four fields are optional: `mode`, limited to `"form"` or `"url"`; the strings `url` and `elicitation_id`; and `requested_schema`, a `Record<string, unknown>`. The type is an intersection with `BaseHookInput`.

```typescript
type ElicitationHookInput = BaseHookInput & {
  hook_event_name: "Elicitation";
  mcp_server_name: string;
  message: string;
  mode?: "form" | "url";
  url?: string;
  elicitation_id?: string;
  requested_schema?: Record<string, unknown>;
};
```